**Q: One of my shops sold nothing this week. Wouldn't the report be cleaner if that location's row were simply left out?**

A: The report-builder skill in Anthropic's Small Business plugin tells Claude to keep the row. Its reasoning is that "a zero is information; a missing row is noise." When a location that appeared last week vanishes, the owner assumes the data is broken and goes looking for the problem. A group with no activity is supposed to appear as a zero with a short note, as in this example from the skill's gotchas file:

```
Sales by location:
  Salem      USD 18,200
  Eugene     USD 19,000
  Portland   USD 0        (no sales recorded this period)
```